Setting values are among the things Claude Tag read-only mode protects. While the mode is on, claude.ai and Slack refuse a person who tries to turn Claude on or off, and they refuse edits to other values such as instructions and the model. The Claude Tag read-only mode rules list exceptions to these refusals. The mode belongs with the Claude Tag API, which is in beta and restricted to Claude Enterprise organizations.